An as-of date, a word like "estimate" or "approximately", and the name a platform gives a metric all describe a figure, so they stay attached to it and do not count as disclaimer text. Actual disclaimers are handled by pointing: a link to a platform's disclaimer or terms page, when a read supplied one, is placed intact in that platform's entry on the brief's Sources line, and without such a link the disclaimer goes unmentioned. This distinction is drawn in alts-brief, a skill in Anthropic's Claude for Financial Advisors plugin.